A Claude Code Bash sandboxing policy, deployed through managed settings, has three exceptions among shell commands and sessions, in addition to the tools and programs that run outside it. Commands matching an `excludedCommands` entry can run unsandboxed, whether an administrator or a developer wrote the entry. Commands that a developer types after `!` run unsandboxed in most sessions. In an Anthropic-hosted environment, Claude Code can start with sandboxing dependencies missing and then runs commands unsandboxed.